**What is DirectBooker on the Claude marketplace?**

DirectBooker is a hotel plugin that you can add to Claude, listed at claude.com/marketplace/plugins/directbooker. Its purpose is to find hotels and then book them direct, meaning with the hotel itself. The listing's tagline reads "Find great hotels, then book direct," and it names three areas the plugin covers: search, availability and reservations. In practice that spans the steps of a hotel booking, from looking for candidates at a destination, to checking whether rooms are open, to making the reservation. The marketplace page carries an "Add to Claude" button for adding the plugin.